**Before we ship our handler for Anthropic's key and bucket webhooks, QA wants to trigger each event on demand. How do we simulate them?**

Anthropic offers no test event for either group in organization webhooks (beta on the Claude API). Each pair has exactly one thing that starts it:

- `external_key.failed` and `external_key.recovered`, which concern customer-managed encryption keys, start only from a real refusal by your key management service (KMS).
- `external_storage.failed` and `external_storage.recovered`, which concern buckets used as customer-owned storage, start only from Anthropic's daily bucket check.

So QA can't ask Anthropic to send a sample of any of the four. The storage events also follow the check's schedule: it runs once a day, and an event can arrive a day or more after the bucket changes.